**Which tools does the Ironclad Contracts plugin actually expose to Claude? I'd like the exact names.**

Ironclad Contracts, Ironclad's plugin in the Claude marketplace, provides six tools:

- `conversational_search`
- `create_obligation`
- `get_obligation`
- `list_obligations`
- `list_obligation_types`
- `update_obligation`

One of the six is named for search, and the plugin offers plain-language search of a user's Ironclad contract repository and workflows. The other five are named for contractual obligations, which the plugin lets users create, read, list and update when they are tied to Ironclad records. Ironclad's Obligation Management tools require the Obligations add-on, and access to them follows the same repository-record permissions as the Ironclad product.